**Q: New admin here. Members say Claude won't draw charts or diagrams for them in Claude for Government. Is there something I have to enable?**

Yes, check **Inline visualizations** under **Config > Product availability**. Claude for Government release 2026.12.09.1 added this setting, off by default, to let Claude draw charts, diagrams, and question forms. The app version matters too: Claude Desktop 18.57950 and earlier versions don't draw them, so members on those versions need a newer one.

Release 2026.12.16.1 then extended the setting to also cover the charts that Claude draws in Code on macOS and Linux, starting with Claude Desktop 19.28495.0.